A coding assistant might post a full paragraph where your interface has room for a single line, or it might report things your users don't need. Both are calibration problems, one of length and one of contents. When they show up in the progress updates that Claude Opus 4.8 writes during a long agentic run, add an explicit description of the desired update to your prompt and provide sample updates alongside it.